The Datadog connector for Claude lists 24 tools on its Claude marketplace page. They cover logs, events, metrics, monitors, traces and spans, incidents, hosts, services and service dependencies, dashboards, notebooks, RUM events, and MCP feedback. The list opens with `search_datadog_logs` and ends with `submit_mcp_feedback`, and the connector's stated purpose is debugging and resolving issues using Datadog telemetry.